**I thought a claude.ai project could carry just one project tag. We need both team and cost code in Claude Enterprise. Do we have to choose?**

You can have both. With Claude Enterprise project tags (beta), a project can hold several tags. The limit is one value for each tag key, which is the category you report on. Consider three projects:

| Project | `cost_code` | `team` |
|---|---|---|
| Market analysis | `CC-4410` | `research` |
| Contract review | `CC-4410` | `legal` |
| Hiring plans | `CC-2075` | `people` |

A report grouped by a tag key adds up usage and cost by value. Grouped by `cost_code`, Market analysis and Contract review land in one `CC-4410` total even though their teams differ, and Hiring plans forms a separate `CC-2075` total.